Base44, a platform that generates applications from natural language descriptions, grew to more than 2 million users globally in under six months, according to Anthropic's customer case study. During that growth Claude served as what the case study calls Base44's "creative center" for planning and UI, meaning the model behind app planning and user interface design. The team had chosen Claude Sonnet as the default for that role.